**`"bypassPermissions"` and `deny` rules in Claude Code**

`"bypassPermissions"` is the `permissions.defaultMode` value under which Claude Code runs everything without asking. It doesn't switch off permission rules, which layer on top of every permission mode. A `deny` rule therefore blocks matching calls in `bypassPermissions` just as it does in the other modes. Set the value in `~/.claude/settings.json`, since from v2.1.257 onward it has no effect in project or local settings.